Clicking through a web console doesn't suit the engineer behind a public library's catalog-search assistant, who keeps every setup step in version-controlled scripts. She wants code that tells Claude Platform about the encryption key the library holds with its cloud provider.

The Admin API does this for customer-managed encryption keys (CMEK). In the Python SDK, `client.organization.external_keys.create()` performs the same action as **Add key** in the Claude Console. It takes a friendly `display_name`, `geo="us"`, and a `provider_config` dictionary whose `type` is `"aws"`, `"gcp"` or `"azure"`. The other entries in that dictionary depend on the provider. For her AWS KMS key:

```python
client = anthropic.Anthropic()

external_key = client.organization.external_keys.create(
    display_name="catalog-search-key",
    geo="us",
    provider_config={"type": "aws", "kms_arn": "<key-arn-from-create-key-step>"},
)

print(f"id: {external_key.id}")
```

The call needs an `org:admin` access token in `ANTHROPIC_AUTH_TOKEN`, with `ANTHROPIC_API_KEY` unset. The printed ID is used next to validate and attach the key.